Claude Sonnet 5.6 (`claude-sonnet-5-6`) does not let a Messages API request disable thinking. It accepts only adaptive thinking, a mode in which the model determines when to think and how much. For code moving from an earlier Sonnet or Haiku model, this counts as a breaking change: a change that can make a request fail or break the code that handles the response. A request that turns thinking off returns a 400 `invalid_request_error`. To satisfy the thinking rule, send the adaptive type or leave the field out.

```python
thinking={"type": "adaptive"}
```